**Q: What does `detection_timeout` in my code execution output mean? The result came back looking ordinary, with no error code.**

It means a Python cell ran past the 90-second wall-clock limit that applies to each cell in programmatic tool calling, the mode where code in Claude's sandbox calls your request's other tools. In that case, the Claude API returns a normal code execution result with a non-zero `return_code` and a `detection_timeout` status message in its output. The `execution_time_exceeded` error code is a separate signal: the API returns it when a whole code execution tool call exceeds the maximum execution time. To detect both kinds of timeout, check for that error code and also inspect `return_code` and the output of normal results.